A "think harder" button in a 3D-printing troubleshooter resends the chat from Claude Haiku 5.5 to a bigger model. The developer wired it to Claude Fable 5.1, and the bigger model answers without the diagnosis that was already reasoned out.

The cause is the model check in preserved thinking, which tests whether the receiving model reads `thinking` blocks from the one that made them. Exactly six other models read Claude Haiku 5.5's blocks: Claude Opus 5.5, Claude Opus 5.6, Claude Sonnet 5.5, Claude Sonnet 5.6, Claude Fable 5.2 and Claude Mythos 5.2. Claude Fable 5.1 is outside that list, so it behaves like any other model: the blocks are dropped as `model_binding_mismatch` and the request returns 200.

Pointing the button at one of the six keeps the reasoning on every platform that offers both models, provided the history is resent unedited.